A team whose recurring Claude Managed Agents job was set up to wait on every tool call can change its mind later. A single session offers no such option, because its choice is locked at creation, but a scheduled deployment can be updated. Since each run's session takes a copy of the deployment's value, the new behavior begins with the following run. The field to update is `async_tools`.